**Fast mode billing in Claude Tag**

Fast mode, the Claude Tag option that gives a Slack thread faster output at a higher cost per token, is billed to the organization when it runs in a channel thread. The charge is handled like any other channel work that Claude does in Slack. What differs is the price: while the channel thread is in fast mode, the fast mode rates apply.